Tomasz runs a Model Context Protocol (MCP) server over the stdio transport for his company's data team. He sends diagnostic messages through the protocol's own mechanism and is about to add many more of them.

Before expanding, he should know that MCP Logging is Deprecated. SEP-2577 deprecated it in specification revision 2026-07-28, and its earliest removal is the first revision released on or after 2027-07-28. That point makes Logging eligible for removal; the Core Maintainers decide the actual removal and may do it later.

The migration path has two parts. For stdio transports, the server logs to `stderr`. For observability, the recommendation is OpenTelemetry. Tomasz's stdio server should write its diagnostics to `stderr` and use OpenTelemetry for observability. Existing implementations SHOULD migrate before the earliest removal, and new ones SHOULD NOT adopt Logging.